**Q: I need every build ever uploaded for one plugin. Should I sort the results myself to find the most recent?**

Sorting is unnecessary. In the Claude Enterprise Plugins API, `GET /v1/organizations/plugins/{plugin_id}/versions` orders versions by `created_at` descending, and the first item is the one the plugin's `latest_version_id` identifies. The request requires the `read:plugins` scope and takes a `limit` between 1 and 1,000.

The Python SDK fetches additional pages as you iterate, so a plain loop covers the full history even with `limit=50`:

```python
client = anthropic.Anthropic()

versions = client.organization.plugins.versions.list(
    "plugin_01Hq3vX8kZcN2mB7pR4tY9wL", limit=50
)

for version in versions:
    print(f"{version.id}: {version.manifest_version}")
```